**Comparing the two groups of tools in the Outreach plugin for Claude**

Outreach, which its Claude marketplace listing presents as an end-to-end AI Revenue Platform for all go-to-market teams, has a Claude plugin with 15 listed tools. All 15 fetch or search data held in Outreach. They divide into a group of three and a group of twelve.

**One tool per data type (three tools).** Kaia meetings, emails and sequences each have a single tool:

- `fetch_kaia_meetings` fetches Kaia meetings.
- `emails_search` searches emails.
- `sequence_search_by_name` finds sequences by name.

**Three tools per data type (twelve tools).** Prospects, accounts, opportunities and users can each be reached in three ways: by ID, by name, or by external ID, which the tool names shorten to `ext_id`.

| Data type | Get by ID | Search by name | Search by external ID |
|---|---|---|---|
| Prospect | `prospect_get_by_id` | `prospect_search_by_name` | `prospect_search_by_ext_id` |
| Account | `account_get_by_id` | `account_search_by_name` | `account_search_by_ext_id` |
| Opportunity | `opportunity_get_by_id` | `opportunity_search_by_name` | `opportunity_search_by_ext_id` |
| User | `user_get_by_id` | `user_search_by_nam` | `user_search_by_ext_id` |

The listing prints the name search for users as `user_search_by_nam`, without the final "e" that the other name searches have.

The groups differ in how many lookup routes they list. A prospect, account, opportunity or user has three, whereas the one tool listed for sequences searches by name. Four data types with three tools each give twelve, and the three single tools bring the total to 15 across seven data types.